**Working copies vanish on a shared workstation without asking**

A lab's research software engineer leaves `claude remote-control` running in `worktree` mode, where each session starts in its own worktree built by her `WorktreeCreate` hook. Some mornings a directory is gone although nobody confirmed anything, while others are still there.

Claude Code is running her `WorktreeRemove` hook, the cleanup counterpart of `WorktreeCreate`. Under `claude remote-control` it runs without a prompt, at two moments: when a session started in `worktree` mode ends without crashing, and when `claude remote-control` shuts down while such sessions are still running. In both cases Claude Code must find no changed or untracked files and no new commits in the worktree.

Since no person approves the removal, the hook should carry its own checks. Claude Code looks for changes with git, so it doesn't see uncommitted work in a worktree that isn't in a git checkout.